An operations manager at a bakery chain asked Claude for a multi-page staffing planner to view in claude.ai, and he wants to know what happens between the request and the finished result. Anthropic's web-artifacts-builder skill, a folder of instructions and scripts that Claude loads for complex claude.ai artifacts, sets out five steps in order:

1. Initialize the frontend repo with `scripts/init-artifact.sh`.
2. Develop the artifact by editing the generated code.
3. Bundle all the code into a single HTML file with `scripts/bundle-artifact.sh`.
4. Display the artifact to the user.
5. Optionally, test the artifact.

The manager sees his planner at step four, once the bundled file is shared in the conversation. Testing comes last in web-artifacts-builder and may be skipped, so it does not hold up his first look.